Porting a workflow from direct Claude requests to Managed Agents means giving up the hand-picked thinking budget. An agent has no such setting, and the control to use in its place is effort, configured on the agent's model. A chosen token budget for thinking works only on the Messages API, where it goes by the name `budget_tokens` and belongs to extended thinking, a deprecated feature for earlier models that Claude 4.7 and later do not support.